Priya maintains a desktop chat client for Model Context Protocol (MCP) servers. A teammate sent her a proposal about letting servers use tools when they borrow the client's model, and she is about to copy its rules straight into her test suite.

The proposal is SEP-1577, "Sampling With Tools", a Standards Track MCP proposal created on 2025-09-30 by Olivier Chafik. It reached Final status and is preserved as a historical record of the design as accepted. Changes made to the protocol after finalization are not reflected in it.

SEP-1577 is useful to Priya for understanding why `tools` and `toolChoice` were added to `sampling/createMessage`. For the requirements her tests should enforce, she needs the current MCP specification and its changelog, which are authoritative.